MCP Tasks are treated differently from other open calls when a Claude Managed Agents (beta) session with async tools reaches its budget cap. An MCP Task is a call that an MCP server runs past the usual MCP tool time limit. If such tasks are the only calls running on a thread, the server cancels them and ends their scripts. It also closes the open calls of those scripts, even calls that are still waiting on the developer.